"Your translation is in progress," Claude tells a user of a subtitle-localization service, and then the conversation simply dies. The finished subtitles never reach Claude. The developer's loop exits as soon as `stop_reason` is `end_turn`, even though the translation job is still working in the background.

That job is an async tool on the Claude API: a slow tool call answered right away with `status: "running"`, whose real result is sent later. For async tools, `end_turn` does not end the loop while any call is still running. The loop has to stay alive so that it can send that call's result to Claude once it is ready. The fix is to track running calls and treat `end_turn` as the exit only when none remain. This loop must be written by hand, since the SDK tool runner doesn't support async tools.